**Q: I saw Anthropic has some recorded session for chip people about Claude Code. Is it a scripted product demo, or can attendees actually ask things?**

It is built around audience questions. The webinar is titled "Claude Code for Semiconductor Teams: Live AMA with Anthropic's Applied AI Team," and Anthropic lists it as available on demand. AMA stands for ask-me-anything, and the session is run as an open one. The invitation asks attendees to bring questions for the three speakers, Eric Burns, Mahima Rupakula and Jeff Garcia, about what is working, what is not, and where Claude's capabilities are heading. Burns is listed under Applied AI at Anthropic, Rupakula under Applied AI, Hardware Design, and Garcia under GTM.